**Can anybody who drops by our GitHub repo type `@claude review` and kick off a review?**

No. In Code Review, Claude's pull request reviewer for Team and Enterprise organizations, a comment command starts a review only when its author has write access to the repository. Someone with that access posts this comment on the pull request:

```
@claude review
```

The same comment from a person without write access doesn't start a review. The restriction applies to comment commands specifically. In repositories where reviews run automatically, opening or pushing to a pull request can also start one, except on drafts and forks.